"Which way of adding my new mouse samples to our existing model should I try first?" asks a research scientist at a small biotech company.

The scArches guide in the scvi-tools skill of Anthropic's bio-research plugin offers two options for model surgery, its term for extending a scVI reference model with new data, and it marks Option A as recommended. Option A aligns the new data, called the query, to the reference's structure with `prepare_query_anndata`. It then builds a model initialized with the reference weights through `load_query_data` and trains it for up to 200 epochs:

```python
scvi.model.SCVI.prepare_query_anndata(adata_query, reference_model)
extended_model = scvi.model.SCVI.load_query_data(adata_query, reference_model)
extended_model.train(max_epochs=200)
```

The alternative, Option B, retrains on combined data. The guide suggests it for a large query and notes that it does not preserve the reference exactly.